**Q: Once the employment-legal interview finishes, what gets saved and where?**

The cold-start-interview skill of the claude-for-legal employment-legal plugin writes a completed practice profile, the document that captures your setup answers, to the plugin config, creating parent directories as needed. Its structure follows a template that ships with the plugin:

```
Template: ${CLAUDE_PLUGIN_ROOT}/CLAUDE.md
Config:   ~/.claude/plugins/config/claude-for-legal/employment-legal/CLAUDE.md
```

The profile's key sections are the jurisdictional footprint (every state and country with employees), the hiring and termination review triggers (when legal sees an offer or a termination), the high-risk flags, and the jurisdiction-specific escalation table.